**Can I ignore the request that triggered compaction when scanning for live async calls?**

*The API didn't store it, so I figured only earlier thread messages matter.*

Include it. On a Claude API message thread using threshold compaction (beta), search your own copy of every message you sent on the thread, and the request that reached the trigger is one of them.

An async call can have several `tool_result` blocks, and only the latest one before the `compaction` block decides its state. If that one has `status: "running"`, the call is running.

Timing matters as well. Do the scan after you've checked the block's `content` and before you send the create request for the new thread. If you find a running call, don't create that thread.